**Twelve IDs sent, ten files back**

An error handler wrapped around a Claude Files API list call won't fire when some of the requested file IDs point to nothing in the workspace. If twelve IDs go out and two of them don't resolve, the request succeeds and lists ten files. Nothing in the form of an error names the absent pair, so the application has to check what it asked for against what arrived in `data`, the response field holding the files. This silent omission is how lists filtered by the `ids[]` query parameter behave.